# Recipe: A Python Deny Builder with Extra Diagnostic Fields for Inference Hooks

**Goal:** return denials that your team can trace later. The setting is Inference hooks, available to Claude Enterprise organizations, where Anthropic sends your AI security server a frame (a request about a prompt, tool calls or a file) and reads back a verdict.

```python
import json, re

REFERENCE = re.compile(r"[A-Za-z0-9._:/-]{1,50}")

def deny(reason: str, reference: str, rule_version: str) -> bytes:
    return json.dumps({
        "action": "deny",
        "deny_reason": reason[:500],
        "reference_id": reference if REFERENCE.fullmatch(reference) else None,
        "rule_version": rule_version,
    }).encode()
```

Send the result with HTTP 200.

**The custom field.** `rule_version` isn't part of the protocol. Anthropic ignores fields that it doesn't know, so a richer object is safe. Keep it modest, because at most 64 KiB is read, and leave it uncompressed. Answer at the configured URL itself: redirects aren't followed and cookies are ignored.

**The trace ID.** A value such as `scan_01HXPT4R9V` lands on the `inference_hooks_request_denied` compliance activity and stays hidden from the end user. Checking the pattern locally matters because Anthropic drops a malformed value silently while still honoring the deny. Make the ID opaque, with no request content or personal data.

**Effects by frame.** The same bytes work for both kinds below.

| Frame | `allow` | `deny` |
| --- | --- | --- |
| Tool call | Calls run and the response goes on | All calls stop, and the response ends with the denied-prompt error and your `deny_reason` |
| File | The file proceeds | The upload is refused, not stored, and that copy isn't passed to Claude |

Each row has limits. Text delivered ahead of the first tool call remains. A file deny might not stop text that the app reads itself and sends with the message, and its reason might not reach the member.